# Briefing: controller-level AI Companion events in the Zoom Meeting SDK for Windows

**Scope.** `IMeetingAICompanionController` holds the global controls for AI Companion, Zoom's AI-powered meeting features. Its events go to a class that implements `IMeetingAICompanionCtrlEvent`, registered on the controller pointer with `aiCtrl->SetEvent(&ctrlHandler)`. The example handler in the partner-built Zoom plugin (part of Anthropic's knowledge-work-plugins repository) overrides five callbacks.

| Callback | What it reports |
|---|---|
| `onAICompanionFeatureTurnOffByParticipant` | A participant turned off an AI feature before the host joined |
| `onAICompanionFeatureSwitchRequested` | A user requested to toggle AI features |
| `onAICompanionFeatureSwitchRequestResponse` | The response to the app's own toggle request |
| `onAICompanionFeatureCanNotBeTurnedOff` | The features that cannot be turned off |
| `onHostUnsupportedStopNotesRequest` | The host's client doesn't support stopping Notes |

**Features switched off before the host arrived.** The first callback delivers an `IAICompanionFeatureTurnOnAgainHandler*`. Its `GetFeatureList()` and `GetAssetsDeletedFeatureList()` methods each return an `IList<AICompanionFeature>*`. The host restores the features with `TurnOnAgain()` or leaves them off with `AgreeTurnOff()`.

**Reading a response.** The signature is `onAICompanionFeatureSwitchRequestResponse(bool bTimeout, bool bAgree, bool bTurnOn)`. The example counts the request as approved only when `!bTimeout && bAgree` holds.

**Features that stay on.** The fourth callback passes its list directly as a parameter, and the example walks it by index after a null check:

```cpp
void onAICompanionFeatureCanNotBeTurnedOff(
    IList<AICompanionFeature>* features) override
{
    if (features) {
        for (int i = 0; i < features->GetCount(); i++) {
            AICompanionFeature feature = features->GetItem(i);
        }
    }
}
```

**Notes.** `onHostUnsupportedStopNotesRequest()` takes no parameters.